A developer at a podcast-hosting company keeps an agent's long system prompt inside an escaped JSON string, which is painful to read and edit. He would like to write it as ordinary text.

With `ant apply` (`ant` CLI 1.30.0 or later), a Claude API agent can be a Markdown file under `agents/`. The frontmatter, the block between the `---` lines, carries the agent's configuration. Everything below it becomes the system prompt. Here is `agents/summarizer.md`:

```markdown
---
name: Summarizer
model: claude-opus-5-6
---

You write concise summaries of podcast episodes.
```

He applies it with:

```bash
ant apply agents/summarizer.md
```

The file contains no field that declares it an agent. `ant apply` infers the kind from the path, and here the `agents/` directory identifies it.